An import script written by Aiko, who maintains a game studio's design notes, copies local file locations straight into requests to a memory store on Amazon Bedrock. Its output includes values such as `levels/intro.md`, `/levels//intro.md` and `/levels/../art.md`.

None of those meets the `path` rules of the Claude API's beta Create a Memory endpoint on Amazon Bedrock, which adds a memory (a text document at a path) to a memory store. A path starts with `/` and has 1 to 20 segments. A segment can't be empty, which rules out the double slash, and it can't be `.` or `..`. A valid path looks like `/projects/foo/notes.md`.

Paths are also case-sensitive, so `/Levels/intro.md` and `/levels/intro.md` are different paths. Aiko changes the script to add the leading slash, resolve dots, drop empty segments and use one capitalization throughout.